# Code review: a first managed settings file for Claude Code

An administrator submitted this `managed-settings.json` for Mac and Windows computers that run the Claude Code desktop app and receive no other Claude Code managed settings. The stated goals were to block external browsing, block Claude's iOS Simulator tools, and turn off usage metrics, error reports and the session survey.

```json
{
  "disableBrowserExternalNavigation": "true",
  "disableMobileSimulatorTools": true
}
```

**Line 2 does nothing.** The desktop app ignores every value of `disableBrowserExternalNavigation` except the JSON Boolean `true`, and a string like this one also logs a warning. Remove the quotes.

**Line 3 is correct.** With the Boolean `true`, Claude's tools for the iOS Simulator pane are blocked and can't be switched back on within the app, though users can still work in the pane by hand. Without it, the tools would follow each person's toggle unless another organization setting disabled them.

**A companion key is missing.** Because these computers get no other managed settings, add `parentSettingsBehavior` with the value `"merge"`. Windows users will also lose WSL sessions once this file exists, until you allow those sessions.

```json
{
  "disableBrowserExternalNavigation": true,
  "disableMobileSimulatorTools": true,
  "parentSettingsBehavior": "merge"
}
```

**The telemetry goals aren't covered yet.** The switches for usage metrics and error reports are environment variables: `DISABLE_TELEMETRY`, `DISABLE_ERROR_REPORTING` and `CLAUDE_CODE_DISABLE_NONESSENTIAL_TRAFFIC`. Put the ones you need in the `env` key of a settings file or in the shell. The session survey has a settings key of its own, `feedbackSurveyRate`.